**What the two Google Cloud token-counting routes share**

Google Cloud (Anthropic managed) at `claude.googleapis.com` and Google Cloud (Google managed) at `aiplatform.googleapis.com` are two routes to the Claude Token Count API, which counts input tokens without creating a Message. They authenticate the same way, with a bearer token produced by `gcloud`:

```bash
-H "Authorization: Bearer $(gcloud auth application-default print-access-token)"
```

Anthropic's sample requests for both routes also include `locations/global` in the URL, directly after the project.